After a customer-managed encryption key (CMEK) has been revoked, certain scan-derived records stay readable, because Anthropic retains them under Anthropic-managed encryption. They come from Anthropic's automated safety scans and include items such as match indicators and pattern identifiers. They are not the content of any conversation. The term for this category of record is safety screening metadata.